**The `@agent-<name>` syntax in Claude Code**

`@agent-<name>` is the manually typed form of a subagent @-mention in Claude Code, usable without the picker. For local subagents, put the agent's name after the prefix. For plugin subagents, follow `@agent-` with the scoped name, which begins with the plugin name:

```text
@agent-my-plugin:code-reviewer
```

While you type this form, the typeahead shows file matches rather than agents. The agent mention still resolves when you submit the message.